**Path B in the rfq-to-quote skill**

Path B is one of the geometry paths in step 7 of the `rfq-to-quote` skill, part of Anthropic's Claude for Manufacturing plugin. Step 7 builds an internal model of a customer's part so the plant can estimate how long it takes to make. Path B applies when a quote line comes with a drawing and also names a different part, whose model is on file, as the starting point, as in "same as our PN-4402-A housing, 10 mm longer." A new revision of a part the plant has already made does not qualify. That line is C2, built from the drawing.